Reading a long agent run in a narrow terminal pane is wearing on a developer who builds a screenplay-feedback tool. He would prefer a browser page, provided he can still reply to the agent from it.

Adding `--web` to `ant beta:sessions connect` (`ant` CLI 1.32.0 or later) gives him that:

```bash
ant beta:sessions connect sesn_011CZkZAtmR3yMPDzynEDxu7 --web
```

The CLI serves the Claude Console's session viewer from a local server on `127.0.0.1`, prints the URL and opens it in his browser. With `--no-browser` it skips the opening step. From the page he can send messages to the Claude Managed Agents session, interrupt the agent, and allow or deny tool calls.

The server accepts no connections from other machines, so the browser has to be on the computer running the CLI. It stays up until he presses Ctrl+C.